A front-end hobbyist opens a generated HTML file full of draggable circles and asks how the page knows which circle the mouse is on. The answer is in the concept-map template of the playground skill, part of the Playground plugin in Anthropic's anthropics/claude-plugins-official repository. The skill produces playgrounds, self-contained interactive HTML files, and this template tells Claude to render the map with a `<canvas>` element and manual draw calls. It lists patterns for the mouse handling. Hit testing, which means finding out which node is under the pointer, checks the mouse position against node bounding circles on mousedown/mousemove. Dragging starts on mousedown on a node, where the code tracks the offset; the node's position is then updated on mousemove.